Seven tools appear on one seller-oriented plugin page in the Claude marketplace. Two have names that refer to deals: `lookup_deal` and `get_deal_answer`. Four mention content: `search_content`, `get_item_content`, `get_content_answer` and `get_content_recommendations`. The remaining one, `generate_pitch`, refers to a pitch. Together they make up the tool list of the Highspot by Seismic plugin for Claude.